A variant manifest reaching the `trade-study-report` skill in Anthropic's Claude for Manufacturing plugin does not always come from the design-space-explore skill; someone may have authored it by hand. Manifests from design-space-explore always show that the engineer confirmed the number of CAD variants, because nothing generates there without that confirmation. A hand-authored one that bypassed the skill is the only case where the record can say `false`. So `trade-study-report` must check rather than assume, and the field it checks is `variant_count_confirmed`.